A marketing analyst at a furniture shop, Ingrid wants to count how often visitors open the site's support widget and how many of those visits turn into real conversations. Her developer built the widget on the Zoom Contact Center Campaign SDK. The Zoom plugin's Contact Center Web Reference Map, part of Anthropic's knowledge-work-plugins repository, names six Campaign SDK events: `open`, `close`, `show`, `hide`, `engagement_started` and `engagement_ended`. Four of them are single words, and the two engagement events use underscores. For Ingrid's report, the developer can count `open` against `engagement_started`, and note `engagement_ended` to mark when a conversation finishes. The map links Zoom's campaigns docs at https://developers.zoom.us/docs/contact-center/web/campaigns/ for the details of each event.